The request body, and not a header, is the place for a profile's ID when Claude is called on Amazon Bedrock's `bedrock-runtime` endpoint. If your code attaches that value as a header, move it into the body for this endpoint. Also verify the model, because only models that accept a user profile ID qualify. With both points handled, the request can use the feature known as user profiles.